**What kinds of alerts should we set up on product metrics?**

The metrics-review skill in Anthropic's product-management plugin advises setting alerts for metrics that require immediate attention, and it describes three kinds. A threshold alert fires when a metric drops below or rises above a critical threshold; the skill's examples are error rate > 1% and conversion < 5%. A trend alert fires when a metric shows a sustained decline over multiple days or weeks. An anomaly alert fires when a metric deviates significantly from its expected range.